A studio making a fantasy role-playing game generates tavern gossip with Claude. A shared helper function adds a few tuning values to every request, meant to make the dialogue more or less random from scene to scene. When a programmer points the helper at `claude-sonnet-5-6`, the gossip calls return a 400 error, although the prompts haven't changed.

Those randomness values are sampling parameters, and sampling parameters are among the settings that can produce a 400 error on Claude Sonnet 5.6. Because the helper attaches them everywhere, it is the first code to inspect.

The programmer should list the sampling values that the helper sends and compare them with "Request requirements" in the migration guide for Claude Sonnet 5.6, found at https://platform.claude.com/docs/en/models/sonnet-5-6/migration-guide#request-requirements. If the error has another cause, the same place describes two further candidates: forced tool use and prefill.